**What comes back after a member is removed?**

*I figured a DELETE would give me an empty body, so my script skips parsing. Does the Claude API send anything when I remove a user from the organization?*

It does send a body. When a call to the beta Remove User endpoint (`DELETE /v1/organizations/users/{user_id}`) succeeds, the Claude API answers with HTTP 200 and a JSON object that has three fields: `type`, `user_id` and `id`.

```json
{
  "id": "user_01WxYzAbCdEfGhJkMnPqRsTu",
  "type": "user_deleted",
  "user_id": "user_01WxYzAbCdEfGhJkMnPqRsTu"
}
```

If you parse it, take the User's ID from `user_id`. The `id` field is deprecated and always repeats the value found in `user_id`.